**Q: What do the font colors mean in financial models made with the claude-agent-sdk-demos xlsx skill?**

The `xlsx` skill in Anthropic's Excel demo assigns four text colors, which it calls industry-standard conventions:

- **Blue (RGB 0,0,255):** hardcoded inputs, and numbers users will change for scenarios.
- **Black (RGB 0,0,0):** all formulas and calculations.
- **Green (RGB 0,128,0):** links pulling from other worksheets within the same workbook.
- **Red (RGB 255,0,0):** external links to other files.

Green and red both mark links, and the difference is whether the value comes from inside the workbook or from another file. These colors are defaults for financial models. They apply unless the user or an existing template states otherwise.